A research memo, a variance analysis, or a deck built from an existing doc is the kind of job that people often break into several requests. Anthropic proposes handing over such a job whole: a single message containing the files and an account of the finished result, with the effort setting kept at Medium. Comparing the output against what one is used to getting from other models completes Anthropic's suggested way of trying Claude Opus 5.5.